The Offering Approval determines which parts of the Anthropic Cyber Defender Program Requirements (version 1.0, effective November 16, 2026) a customer must meet and maintain. It identifies the type of Program Offering, such as a Managed Service or a Constrained Offering, along with the Program Models and Access Tiers. An offering approved under more than one type is subject to each applicable section. Anthropic may update the requirements, and each version states its effective date. Unless the update notice says otherwise, the prior version continues to apply during any transition period under Section 9(b) of the Anthropic Cyber Defender Partner Addendum.